Before writing any code, the developer of a veterinary clinic's records system spends an afternoon looking for the opt-in header that, she assumes, her Rust service must send before it can hand lab-result PDFs to Claude. She has even sketched a wrapper to add that header to every request.

The wrapper isn't needed. Uploading is the job of the Files API on Claude Platform, and in the Anthropic Rust SDK it needs no beta header. The entry point is `client.files()`, called on the same `client` value that sends messages:

```rust
use anthropic::Upload;

let upload = Upload::from_path("lab-results.pdf").await?.content_type("application/pdf");
let file = client.files().upload(upload).await?;
```

The other file operations hang off `client.files()` too: `download`, `list`, `retrieve_metadata` and `delete`. The value returned by the upload has an `id`, which is how a message later refers to the PDF.